A long-haul trucker uses Claude on his Android phone and wants it to check with him before looking at his bank accounts.

His accounts are linked through Personal Finance (beta; Pro, Max, and Ultra plans; US only), which reaches banks through the Plaid network. In Claude for iOS and Claude for Android, he taps "+" next to the message box, then "Connectors," then "Plaid." Under "Set all tools" on Android, or "All tools" on iOS, he picks one setting:

- "Blocked" turns Plaid off.
- "Always allow" turns it back on.
- "Needs approval" makes Claude ask before each read, unless the chat is set to "Automatically approve."

"Needs approval" matches his goal, as long as the chat isn't set to "Automatically approve." His choice also applies to new chats.